**I need a defensible number for how many passes we'd lose by delegating coding work to Claude Haiku 5.5. Is 4.2 points the one to quote?**

Quote it with its range. On Anthropic's 134-task coding benchmark on Claude Managed Agents, Claude Opus 5.5 at `medium` with Claude Haiku 5.5 subagents and a delegation prompt passed 4.2 percentage points fewer than Claude Opus 5.5 alone at `medium`. Some subagent attempts were voided, meaning scored as failures because the evaluation could not confirm that its safety checks saw every step. With that configuration's affected part of the run made again, the gap was 3.6 points (1.0 to 6.3). With safety-stopped and voided attempts removed on both sides, it was 1.7 (4.4 fewer to 1.1 more). The evaluation's rules explain part of the loss, not all of it.